Two definitions come first when putting Claude to work on Anthropic's managed harness: what the agent consists of, and the environment it will run in. The third move is launching a session, a running instance of the agent that points at both definitions. From there the application sends user messages as events and streams back the responses, and finally it steers or interrupts the agent mid-run when needed. These five steps are how a developer builds with Claude Managed Agents, currently in beta.